To control which models members use for chatting and for agentic tasks in the new unified Claude experience, an Enterprise admin needs one list rather than two. A conversation there opens as a chat and can continue in an isolated cloud sandbox managed by Anthropic, and both stages are governed by the same setting: the model allowlist the admin has set. The experience is available on Enterprise plans under the admin label Chat and Cowork unified.